**If I talk a customer into a really generous cap for our app, we can't be refused for spend anymore, right?**

You still can. Two separate settings are in play with Linked billing, the beta Claude Platform feature. Your app's spend cap is a monthly US dollar amount that limits what your one app can bill that customer. The organization's **Monthly spend limit**, set under Spend limits (https://platform.claude.com/spending/spend-limits), covers all of the organization's usage.

Your cap is allowed to be higher than the organization's limit, so a large cap says nothing about how much room the organization has left. Either setting can refuse the requests you bill to the customer, and both return `linked_organization_spend_limit_reached`. A lack of credit that can pay returns that error too.